**`defer_loading` and the speed cost of tool search**

`defer_loading` is the field in a tool definition that makes Claude look the tool up through tool search instead of reading the definition in every request. Tool search trades a little speed for fewer tokens, because Claude has to look a tool up before it can use the tool. For that reason, `defer_loading` should not be added to tools that Claude uses in almost every request. Anthropic suggests keeping an agent's 3 to 5 most-used tools loaded by leaving the field off them.